A Go developer adding fallback after a refusal to a Claude API service may want to see how middleware gets registered on the client, how fallback state appears in code, and how the server-side `fallbacks` parameter is passed. Those three subjects are what one group of runnable programs in `anthropic-sdk-go` covers. The group is known as the refusal-fallback or `fallbacks` examples, and it is present under `examples/` in each Anthropic SDK repository apart from the Rust one.